**Q: I'm new to this. What do I need to have in place before I hook Claude up to Sisense?**

The Sisense MCP connector, which links Claude to an organization's Sisense analytics, lists two prerequisites for a user. First, you need a Sisense account, and that account must be on an instance where Sisense Intelligence (Cloud-Linked Features) is enabled. Second, you need access to the data that you want to ask about. The second point matters because each request runs as the signed-in Sisense user, with existing permissions unchanged, so connecting to Claude doesn't open up data that your account can't already reach.